A podcast producer has a Linux machine with several microphones attached. He wants his app to pick the right one, join a Zoom session's audio and mute itself between segments.

The Zoom plugin for Claude, in Anthropic's knowledge-work-plugins repository, assigns this job to `IZoomVideoSDKAudioHelper` in the Zoom Video SDK for Linux. The helper controls the local user's own audio: mic, speaker and mute. `startAudio()` and `stopAudio()` start and stop it, `muteAudio(true)` and `unmuteAudio()` mute and unmute it, and four methods handle devices.

```cpp
IZoomVideoSDKAudioHelper* audio = video_sdk_obj->getAudioHelper();

IVideoSDKVector<IZoomVideoSDKMicDevice*>* mics = audio->getMicList();
IVideoSDKVector<IZoomVideoSDKSpeakerDevice*>* speakers = audio->getSpeakerList();
audio->selectMic(deviceID);
audio->selectSpeaker(deviceID);

audio->startAudio();
audio->muteAudio(true);
audio->unmuteAudio();
audio->stopAudio();
```

These calls affect only the producer's own client. Like every feature helper, this one does not control other users' streams.